**Reading a rise in blocked calls in Claude Code auto mode**

A sudden increase in blocked tool calls in Claude Code telemetry doesn't always reflect more calls that the auto mode classifier objected to. Partial classifier outages can look like this too, so monitoring only for `"unavailable"` may miss them. The cause is that a check failing midway can finish with the same result as a real block. On v2.1.301 or later, both cases appear in the `claude_code.tool_decision` event with `classifier_verdict` set to `"block"`.